The Deny policy on `CallWithBearerToken` for `LONG_TERM` tokens governs the use of long-term Amazon Bedrock bearer tokens, the API keys that can call Claude. It denies `bedrock-mantle:CallWithBearerToken` and `bedrock:CallWithBearerToken` when the token type is `LONG_TERM`, so calls made with such a token are blocked. Creating a long-term token falls outside its scope. Separate policies control generation, and the Amazon Bedrock User Guide covers them under "Control permissions for generating and using Amazon Bedrock API keys."